The Apollo plugin, which brings Apollo.io prospecting, lead enrichment and sequence loading to Claude Code, is installed in three steps. First, add the plugin's marketplace by running this in Claude Code:

```
/plugin marketplace add apolloio/apollo-mcp-plugin
```

Second, install the plugin:

```
/plugin install apollo@apollo-plugin-marketplace
```

Third, restart Claude Code so that the Apollo MCP server starts correctly.